A backend developer at a small bike shop wants to see how an AI agent's restocking rules can be written down in a file, and hopes to find a public example to read before drafting her own.

Anthropic's `anthropics/cwc-workshops` GitHub repository has one. The reorder-policy skill is a SKILL.md file at this path:

```
agent-decomposition/.claude/skills/reorder-policy/SKILL.md
```

It belongs to the StockPilot workshop materials from Code with Claude 2026, Workshop W5. StockPilot is the workshop's example inventory-management agent for an outdoor-gear retailer, and this skill encodes its rules for two decisions about a SKU (a single stocked product): whether to reorder it, and how many units to order. She can get the file with `git clone https://github.com/anthropics/cwc-workshops`. The repository labels these as workshop materials that are not maintained and not accepting contributions, so she should not expect updates or send in fixes.